Four problems recur when a math multiple-choice item turns out to have two defensible answers: the order of factors, equivalent forms of one value, a correct verdict supported by invalid reasoning, and rounding, units or precision left unstated. Claude is directed to check for each of them directly when verifying that an item has a single defensible answer. The list appears under Gate A in the verification reference of k12-check-for-understanding, one of the skills in Anthropic's anthropics/k12-teacher-skills repository.